**Signed in with claude.ai, but Claude Code still isn't logged in**

A claude.ai sign-in stays incomplete if Claude Code fails to store the resulting login in its credential store. Mac users can run into this partway through a session: Claude Code reads or saves credentials in the macOS login keychain, the keychain later locks (sleep and idle time are example triggers), and the next save fails. The message Claude Code displays for this failure begins `Couldn't save your login`.